Nobody on a newly formed maintenance team can say for certain what their booking system runs on, where it keeps its data, or what other systems it talks to. The second step of Single-system mode in `modernize-assess`, a command of the code-modernization plugin for Claude Code, is a technology fingerprint that records these things with file evidence.

It covers five areas. The first is languages, frameworks and runtime versions. The second is the build system and the locations of its manifests. The third is data stores, such as schemas, copybooks, DDL and ORM configs. The fourth is integration points: queues, APIs, batch interfaces and screen maps. The fifth is whether tests are present, with a rough signal of coverage. The team gets the fingerprint as part of assessing the system:

```
/code-modernization:modernize-assess booking
```